Field notes from a bird-call recorder get turned into readable summaries by a small Rust program, whose author has wrapped every step in hand-written `match` arms. The Anthropic Rust SDK quickstart is leaner: `main` returns `anthropic::Result<()>`, so the `?` operator can pass errors upward. It does so in two places, when the client is created and when the request to the Claude API is awaited.

```rust
use anthropic::{
    Client,
    types::messages::{MessageCreateParams, MessageParam, Model},
};

#[tokio::main]
async fn main() -> anthropic::Result<()> {
    let client = Client::from_env()?;

    let params = MessageCreateParams::builder()
        .model(Model::ClaudeOpus5_6)
        .max_tokens(1000)
        .messages([MessageParam::user("Summarize: 05:10 wren, 05:25 two robins.")])
        .build();
    let message = client.messages().create(params).await?;

    println!("{}", message.text());
    Ok(())
}
```

`Client::from_env()?` covers setup, and `client.messages().create(params).await?` covers the call. The builder chain carries no `?`. The async function is marked `#[tokio::main]` and closes with `Ok(())`.